**Advisor nudge rules for Sonnet and Opus executors**

The mid-conversation nudge, a user message telling an executor model to consult its advisor through Claude's beta advisor tool, did not help the larger executor families in Anthropic's testing. Sonnet executors showed no measurable change in task pass rates, and Opus executors showed a slight decrease. Two rules follow. An Opus executor is never nudged. A Sonnet executor can be nudged, but only after you measure the turn at which it first calls the advisor and set the reminder's timing from that data.